**/draft-response isn't only for complaints, is it? I think it also handles telling a customer something positive.**

That's correct. The `/draft-response` skill in Anthropic's customer-support plugin includes an approach for sharing good news, with a feature launch, a milestone and recognition as its examples. The message leads with the positive outcome. It then connects that outcome to the customer's specific goals or use case, so the news is tied to what that customer is trying to do. Next steps are suggested so the customer can capitalize on the good news, and the draft is meant to express genuine enthusiasm.